A user who asks for a "flash note" or "quick take" wants a different format, one who asks for an "initiation report" needs a different skill, and one asking about a company not yet covered needs an initiation done first. Requests for a post-earnings report, "Q1/Q2/Q3/Q4 results", a "quarterly update", an "earnings analysis" or an "earnings update" on a covered company are the ones that belong to earnings-analysis, a skill in Anthropic's GitHub repository anthropics/financial-services.